**`--plugin-dir` plugins and nested `.claude/skills` folders**

Plugins loaded with Claude Code's `--plugin-dir` flag can contain `.claude/skills` folders. Claude Code 2.1.325 (November 13, 2026) changed nested skill loading so that those folders no longer load when the session was started in a folder above them. To have the skills load, start Claude Code in the plugin folder itself.